Before an AI system goes live, any conflict between its design and the company's own AI policy has to be settled, with one of the two changing. To surface those conflicts, Claude compares each AI impact assessment with the policy commitments recorded in `~/.claude/plugins/config/claude-for-legal/ai-governance-legal/CLAUDE.md` and flags all mismatches, not just some. Anthropic's claude-for-legal repository calls this check the AI policy diff, and it is defined in the aia-generation skill of the ai-governance-legal plugin.